# Version note: three Claude Code failures that received specific messages

The same underlying fault can look different depending on the Claude Code version. Three network-related cases changed at known releases.

**Cloud environments list, v2.1.236.** Claude Code requests the list of your cloud environments when you create a cloud session from the CLI, when you run `/remote-env`, and at other points. Before v2.1.236, an answer that it couldn't read surfaced as a raw JavaScript TypeError. From that version on, the message says `The cloud environments service returned an empty response (HTTP 200 with no body)`, or says that the service `returned a response in an unexpected format`, naming either a non-JSON body or the lack of a usable environments list.

**Refused proxy tunnel, v2.1.238.** When Claude reads an artifact through the proxy in `HTTPS_PROXY` or a related variable, the proxy can refuse to tunnel to the artifact content host. Versions before v2.1.238 reported this as a generic network error. Versions from v2.1.238 on name the cause, as in `artifact content fetch failed (proxy refused the connection: HTTP 407)`.

**Teleported session history, v2.1.296.** Teleporting pulls a cloud session into your terminal. Before v2.1.296, Claude Code did not retry a failed read of the session's conversation history, and after such a failure it could open the session with an empty conversation and report success. The message for that failure is now:

```text
Failed to fetch session from Sessions API: Failed to fetch session logs
```

Claude Code does not open the session in this case, and `claude --teleport <session-id>` exits with code 1 after printing the message. Run the teleport again, then report the problem if it fails the same way.